**Code review: a Go handler that creates a Claude agent on every request**

The function under review runs once per incoming request in a service built on Claude Managed Agents, using the beta namespace of the Anthropic Go SDK.

```go
func handleRequest(ctx context.Context) {
    client := anthropic.NewClient(option.WithAPIKey("your-api-key"))

    agent, err := client.Beta.Agents.New(ctx, anthropic.BetaAgentNewParams{
        Name: "Coding Assistant",
        Model: anthropic.BetaManagedAgentsModelConfigParams{
            ID: "claude-opus-5-6",
        },
        System: anthropic.String("You are a helpful coding assistant."),
    })
    if err != nil {
        panic(err)
    }
    fmt.Println(agent.ID)
    // a session is started from agent.ID here
}
```

**Comment 1: move agent creation out of the handler.** An agent is persistent, so this code makes a new one per request when a single one would serve them all. `Beta.Agents.New` should not run in the request path. Create the agent once, keep the returned ID, and hand that ID to each `client.Beta.Sessions.New` call.

**Comment 2: consider removing the create call from the service.** The recommended approach keeps agent and environment definitions as files under version control, synced by `ant apply`. The CLI then performs creates and updates, and this handler only starts sessions. If the team has to provision from Go, put the call in setup code.

**Comment 3: drop the literal key.** `option.WithAPIKey` is meant for cases where a specific key has to be injected, and nothing here requires that. Write `anthropic.NewClient()` instead. It resolves `ANTHROPIC_API_KEY`, or `ANTHROPIC_AUTH_TOKEN`, or an `ant auth login` profile, and it is the preferred choice for local development. With that change the `option` import can go too, unless other code in the file uses it.